Why does a keyword from the output of a recurring task fail to bring up the run that produced it? In a Claude Enterprise organization using a customer-managed encryption key (CMEK), the answer can be where the run took place. Cowork sessions in the cloud have no search index, so only a term from the title matches them. That category includes cloud runs of scheduled tasks, and a member looking for one needs to search for words in its title.